Long lease summaries from a Claude-powered property management tool sometimes stop mid-sentence during testing. The grader marks them wrong, and the average quality score sinks for a reason unrelated to what the summaries say.

The `status` field in `results.jsonl`, the per-case scores file in the `/claude-api build-eval` layout, separates these cases. The runner sets it to `ok` normally and to `truncated` when the response hit `max_tokens`:

```json
{"status": "truncated"}
```

That fragment sits in the case's row alongside `stop_reason`, `grade` and the other fields. The eval report counts truncated rows and leaves them out of the means, so a clipped answer is not scored as wrong. The developer gets an average over complete lease summaries and a separate count showing how many were cut off.